# Problem set: browser toolset overhead, with solutions

Declaring Claude's browser use tool in a Messages API request adds input tokens called the toolset definition overhead. They pay for the member tool definitions and the tool use system prompt. The default declaration is:

```json
{ "type": "browser_toolset_20260801" }
```

**Problem 1.** An agent on Claude Haiku 5.5 uses the default members. A second agent on Claude Sonnet 5 does the same. What overhead does each request carry?

*Solution.* About 6,610 tokens on Claude Haiku 5.5 and about 6,670 on Claude Sonnet 5. Claude Sonnet 5 is the one supported model with the higher figure; the round number for all of them is about 6,600.

**Problem 2.** Both agents enable all four optional members. Update the estimates.

*Solution.* Add about 880 tokens: roughly 7,490 on Claude Haiku 5.5 and roughly 7,550 on Claude Sonnet 5.

**Problem 3.** A third agent disables several members with `configs`. What is its overhead?

*Solution.* It is lower than the default, but the published figures don't give the amount. Send the request to the token counting endpoint for an estimate.

**Problem 4.** The Claude Haiku 5.5 agent also gets the bash tool and a custom `save_report` tool. Does 7,490 still cover its tool definitions?

*Solution.* No. The bash tool and your own tools have their own token costs, as do the computer use and text editor tools. Count each one on top of the browser figure.

**Problem 5.** Which number should a usage report record?

*Solution.* The value in the response's `usage`, which is exact. The published overhead figures are approximate, and the token counting endpoint gives an advance estimate.